# Decision guide: what to do next with a flowchart Claude has made

Once Claude has drawn a flowchart from your procedure document, the next step depends on what you need from it.

| Need | What to use |
|---|---|
| A different look | A follow-up prompt |
| An editable, shareable or embeddable version | A connector such as Mermaid Chart |
| A chart that keeps pace with a changing process | A dedicated Project |

**If the content is right but the presentation is not,** continue the conversation. Claude can switch the flow direction, for example from top-to-bottom to left-to-right. It can also color the diagram by owner or stage, such as blue for sales, green for customer success and orange for implementation.

**If teammates must edit the chart, or it belongs in your docs,** ask Claude to convert the artifact flowchart (the diagram it created) with the Mermaid Chart connector. Claude turns it into the editable Mermaid.js format, generates a link to an editable playground that you can share, and supplies the raw Mermaid code for embedding in documentation or exporting to other platforms.

**If the procedure will keep changing,** create a Project in Claude devoted to process mapping. Put your process documents and flowchart standards in its Project Knowledge. Whenever a procedure is revised, open a new conversation in that Project and describe the change. Claude has context on the existing diagrams and your conventions, so it updates the affected sections consistently and you avoid rebuilding the flowchart from nothing.